A logistics company lets Claude query its shipment tracking system through internal MCP servers, reached over an MCP tunnel in Claude Enterprise. While searching an old chat channel, an engineer finds the tunnel's connect token, pasted there during a late-night install. Nothing has broken, so she is tempted to delete the message and move on.

Deleting the message doesn't remove the risk. Whoever copied that connect token could take requests meant for the company's MCP servers. Claude Enterprise has a leak response for this situation, and it applies in two cases: you find a connect token or a setup token where others can read it, or you suspect that someone copied one. Proof of misuse isn't required. Her find meets the first condition, so she alerts an Owner, who starts immediately on the tunnel's page to cut off that access.